**Choosing between raw events and filtered text when streaming Claude**

A chat interface mostly needs Claude's words and has little use for events such as MessageStart or ContentBlockStop. The Python SDK offers two routes. Adding `stream=True` to `client.messages.create` yields every event and leaves the parsing to the developer. The easier route drops all non-text content automatically:

```python
with client.messages.stream(
    model=model,
    max_tokens=1000,
    messages=messages
) as stream:
    for text in stream.text_stream:
        print(text, end="")
```

For showing responses to users, the usual pick is this second route, the `stream.text_stream` iterator.